**When in a turn does extended thinking actually happen?**

*New to tool use on the Claude API. I pictured Claude thinking, calling a tool, reading the result and thinking again. Is that what I get by default?*

Not with plain extended thinking, the mode with a fixed `budget_tokens` budget. By default Claude thinks a single time, at the start of the turn, and does no further thinking after tool results arrive. What you pictured is called interleaving, and you get it by sending the `interleaved-thinking-2025-05-14` beta.

The beta helps only on models where interleaving works, so confirm yours is among them. Claude Opus 4.6 is not: it ignores the beta, and adaptive thinking is the option to use on that model.